A museum's exhibit guide calls Claude through Vertex, and a second model grades its answers in the eval. To price one eval pass, a developer multiplied a guessed token count by Anthropic's first-party rates and ignored the grader.

A sound estimate for one pass at one rep starts from recorded data. Take a recent results file, or do a small sample run if none exists, and sum the `usage` fields across all cases. Because this eval is model-graded, the judge calls belong in the sum. Then multiply by the per-token prices of the provider actually in use. First-party prices should not be assumed for Vertex, Bedrock or other providers, so the developer looks up the Vertex rates. Cached reads are cheaper than base input tokens, so they get their own price instead of being counted as ordinary input.